**Comparison: analysis inside a chat and analysis through Rippit**

Rippit is a plugin on the Claude marketplace that gives Claude a data platform. Its listing contrasts working through the platform with working inside a single conversation, where Claude is limited to its context window, the space that holds what it is reading in that chat.

| | Inside a conversation | Through Rippit |
|---|---|---|
| Where the analysis runs | In Claude's context window | In Rippit |
| Records covered | The handful that fit | Every record |
| The next session | Analysis starts over in each chat | Claude can return to saved tables |

**Location of the work.** With Rippit, Claude describes the task once and the platform applies it to each record. Rippit's listing credits this design with keeping large jobs fast and affordable.

**Continuity.** Results are stored as tables that persist from one session to the next, which lets analysis accumulate over time.

**Evidence.** Moving bulk analysis out of the context window does not cut Claude off from the original material. Each finding in Rippit links to the rows that produced it, so Claude can quote the exact ticket, call or document. It can also read conversations in full to extract verbatim quotes behind a finding.

**When the difference matters.** Rippit is intended for questions that need more data than Claude can read by itself, for instance ones that cover every account, every conversation or every record across a company's tools.